Changing which IP ranges are on a Claude API organization's allowlist means sending the whole new list, since every range the request leaves out gets removed. The write is atomic, and it does not change whether enforcement is on or off. The request is `POST /v1/organizations/ip_allowlist`, known in the beta Organization endpoints as Replace IP Allowlist.